**How many requests a code execution task takes**

One request is usually enough when Claude runs Python through the Messages API's code execution tool: the application sends it and the completed answer comes back. An application should not assume this always happens, because the API can pause a turn that runs for a long time. The sign of a pause is in the response's `stop_reason` field, which in that case has the value `pause_turn`.